Technicians at a lift-maintenance firm ask an assistant questions about long PDF service guides. One of them, Ravi, complains that knowing the guide's name is not enough when he is standing in a machine room; he wants to know which pages to open.

The Claude API's citations feature, supported on all current Claude models, returns the page location format when the cited document is a PDF. A citation of type `page_location` carries the fields `start_page_number` and `end_page_number`, along with `cited_text` and `document_title`. The firm's developer can surface them in Python:

```python
for citation in content.citations:
    if citation.type == "page_location":
        print(
            citation.document_title,
            citation.start_page_number,
            citation.end_page_number,
        )
```

Here `content` is a text block of the response that has citations. The check on `type` matters because plain text documents produce `char_location` citations and custom content documents produce the content block location format.